**`ClaudeSDKClient` with an MCP server (Python)**

`ClaudeSDKClient`, imported from `claude_agent_sdk` together with `ClaudeAgentOptions`, runs a Claude Agent SDK agent inside an `async with` block. The Claude Cookbook pattern for an MCP (Model Context Protocol) server sends a prompt with `query`, collects messages from `receive_response`, and takes the final answer from the last message's `.result`. Below, `git_mcp` is the dictionary that defines the Git server:

```python
from claude_agent_sdk import ClaudeAgentOptions, ClaudeSDKClient

messages = []
async with ClaudeSDKClient(
    options=ClaudeAgentOptions(
        model="claude-opus-5-5",
        mcp_servers=git_mcp,
        allowed_tools=["mcp__git"],
        disallowed_tools=["Bash", "Agent", "WebSearch", "WebFetch"],
        permission_mode="acceptEdits",
        setting_sources=[],
    )
) as agent:
    await agent.query(
        "Explore this repo's git history and provide a brief summary of recent activity."
    )
    async for msg in agent.receive_response():
        messages.append(msg)

print(messages[-1].result)
```